A regional sales head must explain to the board why one rival keeps beating her team. Meanwhile, one of her reps just wants to stop retyping call details and writing recap emails.

Attention's platform, with Claude as its reasoning engine, serves both roles, according to Anthropic's case study. Sales leaders can ask complex questions such as "Generate a report on why we lost deals to Competitor X last quarter", and the platform analyzes patterns across thousands of conversations. Leaders can also configure automated triggers that surface churn risk, the chance that a customer will leave, before the customer is lost. For individual contributors, Claude analyzes call transcripts to fill fields in a CRM (customer-record system), Salesforce or HubSpot. It then drafts follow-up emails that reference specific pain points from the conversation.